The head of a three-person security team is deciding whether her staff could do their routine asset and alert work by chatting with Claude. Before approving anything, she wants a clear list of which jobs are covered.

The JupiterOne connector for Claude covers six, according to its marketplace listing. JupiterOne is a risk management platform that maps cloud resources, identities, devices, vulnerabilities and their relationships into a queryable graph. Working in natural language, a user of the connector can:

- run J1QL queries, the queries used against the JupiterOne asset inventory
- explore entity types
- triage active alerts
- create and evaluate detection rules
- review integration ingestion status
- build dashboards

She can compare this list with her team's weekly tasks. The listing adds one condition that applies to all six: each action runs with the user's existing JupiterOne user permissions.